Confirming that Claude is really off in a channel used by several Slack Enterprise Grid workspaces takes more than one reading. Another workspace may have Claude turned on for that same channel, and that can be enough for Claude to be on. So an off result in the `enabled` setting, as returned for a shared channel by the Claude Tag API (beta, Claude Enterprise organizations only), is inconclusive by itself.